`email` is the HubSpot contact property that the `crm-autopilot` skill in Anthropic's Small Business plugin treats as its primary identifier. The skill relies on it both to look contacts up and to deduplicate them, meaning to avoid duplicate records for one person. Whenever the skill creates a contact, it always sets this property. As a search key, it is compared by case-insensitive exact match, so capitalization is ignored but the address must otherwise be identical.